# Workflows and workflow runs in Claude Managed Agents

Some jobs don't fit in one conversation. A review of hundreds of documents is a typical case. Claude Managed Agents handles such jobs with dynamic workflows, a beta feature that lets an agent write a program to coordinate other agents.

Three terms describe the feature. A **workflow** is a program, written by an agent, that runs many agents and combines what they return. A **workflow run** is the execution of one workflow. **Dynamic workflows** names the feature itself, which allows an agent to write workflows and start runs.

The author of a workflow is the agent that the session runs. You describe the work, and that agent writes a workflow for it. The resulting program runs other agents, collects each one's result, and combines the results.

Execution belongs to the server, which runs the workflow in the background. The session's agent is therefore free while a run is under way: it can keep working, end its turn, or check on the run. One session can also have several runs open at the same time. Your application follows them on the session's event stream.

Every agent in a run works in its own session thread. The server creates those threads as the workflow needs them, and the prompt that each agent works on is written by the workflow program. The threads are separate, but the files are common to all of them, because a run's agents work with the same files in the session's sandbox.